**After the reviewers finish in `/feature-dev` Phase 6**

Phase 6 (Quality Review) of the `/feature-dev` workflow in Anthropic's Feature Development Plugin continues after its three `code-reviewer` agents report back. The workflow consolidates their findings and identifies the highest-severity issues. It then presents the findings and asks the user what to do, offering three options: fix now, fix later, or proceed as-is. Issues are addressed according to that decision. The plugin's sample output for this phase ends with the question "What would you like to do?"